**Go developer here. My Claude API call succeeded, yet the returned message has no request ID on it. Where is it hiding?**

In the raw response. The Go SDK exposes the ID from the `request-id` header through its raw-response accessor, `option.WithResponseInto()`. Three other SDKs work the same way: C# with `WithRawResponse`, Java with `.withRawResponse()`, and PHP with `->raw`. Only three SDKs put the ID on top-level response objects: Python and TypeScript as `_request_id`, and Rust as `request_id()`. Ruby is the odd one out, since it uses middleware for the request ID and for any other response header.